**Q: We run Claude on a couple of platforms, and I'd love to keep one JSON payload for creating Workspaces. Does Google Cloud (Anthropic managed) need its own body format?**

The reference examples for the Claude API's Create Workspace endpoint (beta) use an identical body for Google Cloud (Anthropic managed), the direct Claude API and Claude Platform on AWS:

```json
{
  "name": "Workspace Name",
  "display_color": "#6C5BB9",
  "external_key_id": "ekey_01SDCCSbTxrXDpWc1phhtcfK",
  "tags": {"env": "prod", "team": "platform"},
  "user_profile_id": "uprof_01SDCCSbTxrXDpWc1phhtcfK"
}
```

The URL and authentication are what differ. Take care with `external_key_id`, the ID of a customer-managed encryption key (CMEK) configuration. It requires CMEK to be enabled for your organization, and it is write-once, so an attached key cannot be detached or replaced. On Claude Platform on AWS, the value for an AWS KMS key is the key's ARN.